A skill directory in a GitHub repository mounted on a Claude Managed Agents (beta) session is a folder directly under the root `.claude/skills` that contains `SKILL.md`. Discovery at session start matches exactly `.claude/skills/<skill-name>/SKILL.md`, one directory level deep. The folder may hold only that file or carry supporting files too:

```
.claude/skills/code-review/SKILL.md
.claude/skills/release-process/SKILL.md
.claude/skills/release-process/scripts/run_checks.sh
```

Here `code-review` and `release-process` are both discovered, and `run_checks.sh` ships as part of the second skill.